# How to handle client tools in a resumable turn

Client tools are tools that your application runs when Claude returns `tool_use` blocks. With Resumable Messages, a Claude API beta enabled through the `resumption-2026-10-08` header, one turn can span several responses, and a pause can land in the middle of a tool call. For requests that enable the feature, follow the procedure here in place of the steps that other features give for the same stop. In the SDK, pass `resumption` through the beta Messages methods.

1. **Leave an unfinished call alone.** A call that was cut off by a pause must be neither parsed nor executed.
2. **Return complete calls unanswered during the pause.** Every complete `tool_use` block goes back together with the turn's other complete blocks. No `tool_result` accompanies it yet.
3. **Wait for `stop_reason` to be `tool_use`.** That value is the signal to run tools.
4. **Collect calls from the whole turn.** Run the calls found in every response, except skipped calls. The final response may contain no `tool_use` block at all.
5. **Send the results.** Add a new `user` message holding one `tool_result` for each call you ran. On that request `resumption` stays enabled and the token is omitted:

```json
"resumption": { "type": "enabled" }
```

Server tools, which the API runs itself, follow a different path. Their `pause_turn` response includes `stop_details.resumption` and never holds an incomplete block. When you resume with the token, the API runs every server tool call still lacking a result, again excluding skipped calls. Once any response in the turn has returned a `container` object, each resuming request must carry the most recent container ID.